An alert meant to page the on-call engineer of a comic-book scripting tool has never fired. It sits in a Python `except` block around the Claude call and is supposed to trigger when neither the main model nor any backup will write a scene. Writers, meanwhile, report scenes that never arrive.

The tool uses client-side fallback, the beta Claude SDK middleware that retries a refused request on each listed model in turn. When the whole list declines, nothing is raised: the SDK hands back the last refusal as the response.

An exception handler therefore can't detect this outcome. The engineer moves the alert after the call, where the code inspects the stop reason of the returned response, and shows the writer a message when that response is still a refusal.